**Which MCP roadmap areas each maintainer covers**

Den Delimarsky appears as a responsible Core Maintainer in three areas of the Model Context Protocol (MCP) roadmap dated 2026-11-16, with different partners in each. With Paul Carleton, the shared area is Agent Identity and Enterprise-Ready Security. With Kurtis Van Gent and Peter Alexander, it is Improved Primitives. With David Soria Parra, it is Improved SDK Developer Experience. A would-be contributor to agent security, primitives or SDK work can contact these people through Discord.